`/slack/events` is the inbound route of the Slack × Claude Managed Agents quickstart in anthropics/claude-quickstarts. When a user writes an `@mention` of the agent in Slack, the request reaches this route. The route calls `sessions.create` to open a server-side Managed Agents session, attaches routing metadata (`slack_channel` and `slack_thread_ts`), and returns 204. Claude then runs to idle on Anthropic infrastructure.